A university's research computing team keeps its own Claude Code configuration on a shared server, and none of it concerns isolation. Even so, staff who connect from Claude Desktop over SSH read that the organization's sandbox policy "isn't fully applied on `<host>`, so shell commands there may go beyond its limits".

Claude Desktop 2.26454.0 or later shows this when it asks Claude Code on the host about the policy's sandbox and the result is the `reason` `overridden`. Claude Code managed settings on the host can replace the Claude Desktop policy even when they never mention the sandbox. They can also turn the sandbox off or loosen it.

One more cause applies when `sshHostSandboxUnavailable` is set to `refuse`: entries in `sandbox.excludedCommands`. The team should start with the host's managed settings, where setting `parentSettingsBehavior` to `"merge"` is part of the fix.